A product owner at a fitness app company cannot code and dislikes drafting long specifications. She doubts she could run the step that turns an approved idea into something engineers can plan against. Anthropic's AI-native SDLC playbook says its requirements and design play needs no engineering skill; the infrastructure is a product owner with Claude access. Two prerequisites come first: an `intent.md` file, the proto-spec describing the idea, and the organization's brand, security, compliance and UX policies written as skills that guide Claude. With those ready, Claude produces the requirements and design spec from the accepted intent. Her role is to review that spec, and she doesn't write it. The goal is a spec the engineering team can plan against, with areas of concern flagged.